`ant auth logout --profile admin` cleans up one named profile in Claude Platform's `ant` CLI: the profile's tokens are revoked on the server and its credential is deleted.

```bash
ant auth logout --profile admin
```

It matters after an admin sign-in with the `org:admin` scope, because activating a different profile leaves the admin profile's credential on disk. Run it if you won't need that credential for your next admin session, and substitute the profile's actual name if it isn't `admin`.